**Knowing who has brought their history over**

Beatriz, who leads her publisher's migration off Claude Enterprise, tracks progress in a spreadsheet that staff are supposed to tick once their chats are copied. Half of them forget.

Claude Desktop on 3P, the desktop app on a third-party provider, can supply the count through telemetry. It logs the event `desktop_claude_ai_import` for each claude.ai history import, and for sign-in imports the event names the source organization. Beatriz can use these events to count who has imported.

The event has requirements. The organization needs OpenTelemetry export to its own collector, `otlpDesktopLogLevel` must be set to `info`, and devices must run Claude Desktop 2.26454.0 or later. She asks the observability team to confirm all three before the next wave of users moves.